**Claude Sonnet 5.6, Opus 5.6, and Fable 5.2 at a glance**

| Model | Input / output per million tokens | Latency |
| :-- | :-- | :-- |
| Claude Sonnet 5.6 | $2 / $10 | Fast |
| Claude Opus 5.6 | $4 / $20 | Moderate |
| Claude Fable 5.2 | $8 / $40 | Moderate |

These are base prices, and the latency ratings are relative to the current lineup. All three models have a 1M token context window and 128K max output, the same as Claude Haiku 5.5.